**Worked example: recording a revision in the clinical-trial-protocol skill's template**

Suppose a team drafted its protocol from `FDA-Clinical-Protocol-Template.md`, the template bundled with the clinical-trial-protocol skill in Anthropic's anthropics/healthcare repository, and now revises two parts of it. The title page offers these fields:

```
<Title>
Protocol Number: < Number>
National Clinical Trial (NCT) Identified Number: <Number, if available>
Principal Investigator: < Principal investigator>
<IND/IDE> Sponsor: <Sponsor name, if applicable>
Funded by: < NIH Institute or Center (IC)>
Version Number: v.<x.x>
<Day Month Year>
```

IND stands for Investigational New Drug and IDE for Investigational Device Exemption. For a new version, the team updates the last two lines, because the template says every version should have a version number and a date. The date goes day first, then the month spelled out, then the year; the template's own sample is 23 June 2015.

After the version number and date comes a table headed "Summary of Changes from Previous Version." It has three columns:

| Affected Section(s) | Summary of Revisions Made | Rationale |
|---|---|---|
| 4.4 End of Study Definition | (what changed) | (why it changed) |
| 5.1 Inclusion Criteria | (what changed) | (why it changed) |

The template's numbering tells the team what to put in the first column. Section 4, Study Design, runs from 4.1 Overall Design through 4.2 Scientific Rationale for Study Design and 4.3 Justification for Dose to 4.4 End of Study Definition. Section 5, Study Population, holds 5.1 Inclusion Criteria, 5.2 Exclusion Criteria, 5.3 Lifestyle Considerations, 5.4 Screen Failures and 5.5 Strategies for Recruitment and Retention. A change to retention strategies would therefore be logged against 5.5, and a revised dose justification against 4.3.